**Q: Curious what a finished sequence looks like. What job does each email do in the outreach-composer skill's example?**

The worked example in the output template of outreach-composer, part of Anthropic's Small Business plugin, uses made-up people and companies to illustrate four messages over 21 days.

1. The opener, "Kellogg Street", is grounded in a specific trigger: a permit the prospect filed for a building.
2. On day +4, "Re: Kellogg Street" follows up with a customer result, a fictional client that went from 9 contracts to 1 and saved 14%.
3. On day +11, "Heads up on the code change" flags a new commercial refrigerant rule, which is useful to the prospect either way.
4. On day +21, "Last one from me" is a clean close-out that leaves the door open.